**Is it true that Banner Health wants to halve clinicians' admin work by the end of 2029?**

Yes. Banner Health set a goal of achieving a 50% reduction of administrative tasks for clinicians by the end of 2029, while improving the experience of both patients and providers. The health system set this target against the backdrop of a national provider shortage. The 50% figure is a goal and not a measured result: Anthropic's case study says that BannerWise, Banner's Claude-powered enterprise AI platform, created a foundation for reducing provider administrative burden by 50% over four years.